**Q: We manage Kubernetes declaratively, partly with Argo CD and partly with applied manifests. Is deleting the Secrets the next move after stopping a compromised Claude Enterprise MCP tunnel?**

Not quite. Before you delete the credentials, handle whatever can still run.

For an **Argo CD** install, decide whether the Application will be reused for the replacement tunnel. If it won't be, delete it, because automated sync brings the Deployment back. A tunnel whose banner said "This is a beta tunnel" doesn't get its Helm values reused.

For a **`kubectl apply`** install, delete the resources in that install's manifests from the cluster.

Credential deletion follows, in the install's own cluster context and under its own name. Any evidence copy that your security team needs goes into encrypted offline storage before anything is deleted.